Kertu has just joined a small company in Tallinn as its finance lead. The company keeps its accounts in the Arfiti ERP, its business management system, and she wants to know whether anything exists for Claude that deals with the filings specific to her country.

The Claude plugin marketplace on claude.com lists a plugin named Arfiti Estonia. Its listing describes it as the "Estonia country pack for the Arfiti ERP". That matches her case on both counts, since the pack is for that ERP and for that country. According to the listing, it covers the monthly VAT return, payroll, the annual report and a guided build of a full year's books. She can find it at https://claude.com/marketplace/plugins/arfiti-estonia.